**Four terms to know before configuring Claude Opus 4.8**

**Effort.** A Claude API parameter that sets how much intelligence Claude applies against how many tokens it spends. Turning it down gives up capability in exchange for speed and lower cost. Claude Opus 4.8 accepts five values, in ascending order: `low`, `medium`, `high`, `xhigh` and `max`. Coding and agentic projects should begin at `xhigh`, which is the best choice for most of them.

**Adaptive thinking.** The thinking mode that a request enables on Claude Opus 4.8 with this setting:

```text
thinking: {type: "adaptive"}
```

A Claude Opus 4.8 request that omits the setting runs with thinking off. Once it is on, wording in the prompt can make thinking trigger more or less often.

**Max output token budget.** The ceiling on the tokens the model may produce. It matters most at the top two effort levels. With `xhigh` or `max`, Claude Opus 4.8 needs room to think and to act across its tool calls and subagents, so the budget should be large. A value of 64k tokens is the starting point, to be tuned afterward.

**Verbosity.** How long the model's responses run. Claude Opus 4.8 has no fixed default length. It estimates how complex the task is and sizes the answer to match, which usually means a brief reply to a simple lookup and a much longer one to open-ended analysis.

These terms meet in a typical coding agent: effort at `xhigh`, thinking enabled explicitly if it is wanted, an output budget starting at 64k tokens, and replies whose length varies from task to task.